**Recalculating formulas by hand with the Excel demo agent's script**

*How do I trigger a formula recalc myself in the claude-agent-sdk-demos Excel agent? And can I cap how long it runs?*

Use `recalc.py`, a script included in the xlsx skill of the Excel agent (`excel-demo/agent` in anthropics/claude-agent-sdk-demos). It recalculates formulas with LibreOffice. Activate the Python virtual environment from the agent folder, then pass the script your file:

```bash
source .venv/bin/activate
python .claude/skills/xlsx/recalc.py <excel_file> [timeout_seconds]
```

The second argument is an optional timeout in seconds. This example runs the script on the demo's sample budget file with a 30-second timeout:

```bash
python .claude/skills/xlsx/recalc.py Budget_Tracker.csv 30
```